The top-level `compaction` parameter belongs to compaction on demand, the beta Claude API feature in which the application asks Claude to summarize older turns on the server. It is used together with this beta header:

```
compact-2026-09-04
```

One exception limits where it applies: compaction on demand is not available with message threads. Compaction at a token threshold, the other server-side kind, has a separate beta header.